**Running out of usage in the middle of a deadline**

A grant writer at a state transportation office drafts long applications with Claude in Claude Desktop. Twice she was cut off mid-draft because she had used up her allowance, so she now keeps a sticky-note tally of her hours to guess when it will happen again.

Claude for Government release 2026.12.22.1 addressed this by adding warnings that appear when a member nears a usage limit. The warnings cover both the 5-hour limit and the 7-day limit, and they show up in Chat, Cowork, and Code.

The warnings require Claude Desktop 19.56994.0 or later. If the grant writer runs an earlier version, the step for her is to move to 19.56994.0 or later. She can then watch for the warning and decide which sections of the application to finish first.